`virtualAudioSpeaker` and `virtualAudioMic` are the session context fields that the Zoom plugin's troubleshooting guide sets to get audio working with the Zoom Video SDK on headless Linux. The guide's solution is virtual audio:

```cpp
session_context.virtualAudioSpeaker = new VirtualSpeaker();
session_context.virtualAudioMic = new VirtualMic();
```

A separate audio symptom, receiving no audio callbacks at all, has a different cause in the same guide: PulseAudio has not been configured.